Putting a Claude Platform workspace under your own encryption key can have a side effect that has no off switch. When an admin attaches a customer-managed key (CMEK), held in AWS KMS, Google Cloud KMS or Azure Key Vault, a second feature may be enabled for that same workspace, and it can't be disabled. The feature is called Access Transparency.